# Schema review: storing Claude conversations that include thinking

A team proposed this table for saving Claude API conversations:

| Column | Holds |
| --- | --- |
| `answer` | joined text of the reply |
| `reasoning` | joined thinking text |
| `sig` | one signature, fixed width |

The review rejected it, for four reasons.

**It cannot reproduce `content`.** Thinking blocks return to the Messages API by adding the response's `content` to `messages` as a single assistant message, with nothing changed. During a tool loop this is mandatory: a request that returns tool results must include every thinking block of the turn in progress. Store the array whole.

**Rebuilding it invites 400 errors.** The API rejects a run of thinking blocks that was edited, reordered or partly dropped, and joining several blocks into one column alters the run. A loader also gets a 400 if it places a thinking block in a `user` message, adds `cache_control` to one, or ends the request on one.

**The `sig` column assumes a length.** A block's `signature` is the full thinking in encrypted form, which the API uses to check that Claude authored the block and to recover the reasoning later. The value is opaque, so nothing may depend on its size or parse it. It doesn't change with the `display` setting.

**Context is missing.** On models with preserved thinking, a block is bound to the system prompt, tools and messages that precede it, so those belong in the record. The producing account is worth saving too. A signature carries across platforms, but some models' blocks are usable only in the account that created them or a linked one.